**Self-test: time pressure and slow tasks in Claude API agents**

Mark each statement true or false, then read the answer.

**1. Showing Claude a clock only affects the slowest tasks.**
False. There are two related prompt changes: stating that time matters, and displaying the elapsed time. Both are meant to shorten the typical task as well as the tail.

**2. Anthropic's measured effect for these changes applies wherever you put the clock.**
False. The figures describe the placement that was measured. With a different placement they do not carry over, and you need your own timings and eval.

**3. A mid-conversation system message is the first choice for delivering the clock.**
True, on models that accept one. A new message is the preferred form. The fallback is to put the clock at the end of the newest user message.

**4. Outdated clocks from earlier turns should be cleaned up.**
False. Leave every earlier clock as it was sent, so the cached prefix of the prompt still matches.

**5. A last-call message, which warns the model that its next call is the final one, needs its own placement rule.**
False. It follows the clock's rule: a new message or, in the in-message form, the end of each tool result in that turn. Some models may treat harness text inside or straight after a tool result as a prompt injection, so check the target model first.

**6. A hedged request, a second attempt started at a deadline, speeds up tasks that are slow because they are long.**
False. The second attempt is long too. Hedging is expected to pay off mainly against sampling variance and stalls.